The simulation outputs that Rasheed needs sit on a department file server, and he tries to give Claude Code on Windows access to them by passing `\\server\share`. The folder isn't accepted.

Claude Code can't add most network paths as working directories, the folders whose files Claude has access to. A UNC share such as `\\server\share` is one of them. The reason is that looking up such a path can contact the host it names.

On Windows, the supported route has two steps. Rasheed first maps the share to a drive letter, then passes that drive with the `--add-dir` argument when he launches Claude Code. With the share mapped to `Z:`, the command is:

```
claude --add-dir Z:\
```

The drive is passed at launch, as part of the startup command.